**Turning off an MCP server listed under Managed MCPs in Claude Code**

A Claude Code user who doesn't want one of the servers shown under **Managed MCPs** in `/mcp` can switch it off there for their own use. Deleting or editing it is not possible: `claude mcp remove` answers that the server is provided by the organization. Adding a same-named entry doesn't override it either; where no `managed-mcp.json` file is deployed, that entry is stored but unused as long as the organization's server exists. Such servers come from the `managedMcpServers` managed setting, read by v2.1.259 and later.